# Worked example: building a `groups_jsonpath` expression for the Claude apps gateway

Suppose your identity provider (IdP) puts roles into the token as one object per application. The values below are illustrative:

```json
{
  "user_authorization": [
    { "resource_id": "app-1042", "permissions": [{ "name": "engineers" }, { "name": "leads" }] },
    { "resource_id": "app-2077", "permissions": [{ "name": "admin" }] }
  ]
}
```

The gateway's application is `app-1042`, so its groups should be `engineers` and `leads`. The `admin` role belongs to a different application and must not count. For a token shaped this way, the Claude apps gateway offers `oidc.groups_jsonpath`, used in place of `groups_claim`.

Build the expression from the RFC 9535 JSONPath parts that the field accepts:

1. `$.user_authorization` picks a field. A field is written `.name` or `['name']`.
2. `[?@.resource_id=='app-1042']` keeps the entries whose `resource_id` is that string. The general form is `[?@.field=='value']`.
3. `.permissions` picks the role list inside the matching entry.
4. `[*]` visits each entry of that list.
5. `.name` takes the role name from each one.

Put together in `gateway.yaml`:

```yaml
oidc:
  groups_jsonpath: $.user_authorization[?@.resource_id=='app-1042'].permissions[*].name
```

The expression yields `engineers` and `leads`. For your own deployment, substitute your IdP's field names and ID. In step 2, match on an ID that the IdP assigns, not a display name, so that roles from other applications stay out of the gateway's groups.

Before deploying, confirm that each gateway replica runs v2.1.331 or later. An older one fails to boot with this key in its configuration.